**Rendering the context-usage card without parsing markdown**

A host that displays context usage from the `/context` command does not have to pick apart the markdown table. From release 0.3.232 of the Claude Agent SDK for TypeScript, the result message for `/context` came with structured data for drawing the context-usage card. The data sits in the `context_usage` payload, and the TypeScript type introduced for it is `SDKContextUsage`.